**Two colleagues, two different results**

After their firm changed its Claude Desktop third-party (3P) configuration, two architects compared screens. Jonas had his old chats plus his projects and live artifacts. Amara had her chats, but some of the rest was missing. She updated the app and expected her results to match his.

The difference comes from the version on which the automatic copy of earlier third-party sessions ran. This copy brings over work that Claude Desktop stored on the computer under an earlier third-party configuration. On Claude Desktop 5.11492.0 or later, it carries projects, live artifacts, and the other migrated items together with the sessions. A version before 5.11492.0 left out some items or brought them differently.

Updating helps Amara only in part. An update can bring some of the missing items, but whatever already arrived stays as it arrived, so she should check those items herself.